Replacing a run's history with a summary has two requirements in the Go SDK's tool runner for the Claude API, a beta helper that carries out tool use loops. One is a beta entry: `Betas` has to contain `anthropic.AnthropicBetaCompact2026_09_04`. The other is a method call on the runner with an `anthropic.BetaCompactionConfigUnionParam{}` as its argument. That method is named `CompactBeforeNextTurn`.

```go
// Betas contains anthropic.AnthropicBetaCompact2026_09_04
runner.CompactBeforeNextTurn(anthropic.BetaCompactionConfigUnionParam{})
```